"Warn me when the agent is nearly out," asks the product manager of an online course builder. The lesson-drafting agent runs on `claude-opus-5-6` with a token allowance, and the developer searches the Python SDK for a getter that returns what is left.

No such getter exists. With task budgets (beta, header `task-budgets-2026-03-13`), the countdown is visible only to the model. Claude API responses carry no remaining-budget field, the `usage` object holds no `task_budget` information, and the SDK has no accessor for it.

The warning has to come from the client's own arithmetic: sum token usage across the requests in the loop. A client carrying a budget across compaction can also pass its own figure forward in the `remaining` field of `task_budget`. The sum is an estimate of the model's view, since a client that resends full history might count differently from the countdown.